**Briefing: what the Zoom plugin's Unity skill points to**

*Scope.* The skill named `zoom-video-sdk-unity` is part of the partner-built Zoom plugin in the anthropics/knowledge-work-plugins GitHub repository. It is intended for developers building custom video session experiences based on Unity, and for the work of mapping Unity scene and UI state to Zoom Video SDK events.

*Documentation.* The first entry under the skill's "Key Sources" heading is labeled "Docs" and links to the Zoom Video SDK documentation for Unity at https://developers.zoom.us/docs/video-sdk/unity/.

*API reference.* A second entry, labeled "API reference", lives on a different host from the docs: https://marketplacefront.zoom.us/sdk/custom/unity/index.html.

*Broader guide.* The third entry is a file within the plugin rather than a web address. Labeled "Broader guide", it is `../SKILL.md`, the parent Video SDK skill file one directory above the Unity folder.

*Operations.* Apart from those three key sources, the skill has an "Operations" heading with a single item, `RUNBOOK.md`. The skill describes this runbook as a 5-minute preflight and debugging checklist.

*How the pieces divide.* Two of these pointers, the docs and the API reference, lead to Zoom web pages about the Unity SDK. The other two stay inside the plugin's own files. The parent `SKILL.md` supplies the broader Video SDK guide, and `RUNBOOK.md` supplies the short checklist for preflight and debugging.